**Failure counts that do not add up after a mass delete**

Research coordinator Tuan tried to clear a large batch of outdated material from a Claude project in one go, and the attempt failed. The developer helping him finds fewer individual entries in the log than the number of items Tuan selected.

The Compliance API flags this mismatch with two activity types. `claude_project_document_bulk_deletion_audit_truncated` records that a bulk request to delete documents from a Claude project failed with more documents requested than were individually recorded in the audit log. `claude_project_file_bulk_deletion_audit_truncated` records the same for files. When either one appears, the individual entries cover only part of what the request asked to delete.

```http
GET /v1/compliance/activities?activity_types[]=claude_project_document_bulk_deletion_audit_truncated&activity_types[]=claude_project_file_bulk_deletion_audit_truncated
```